A business owner may want to know how profitable the company is, how its cash flow and balance sheet look, and how it compares with similar businesses in its industry and region. Those analyses and that benchmarking are offered in Claude by a connector whose listing says it produces "decision-ready insights" from financial data and "now takes action on it, too." That connector is "[Retiring] Intuit QuickBooks", due to be removed from the directory on Dec 22, 2026.